**Summing Claude API cost values safely in Python**

Adding a string to a number fails in Python, so code that totals Admin API costs should not assume that every value is numeric. The Claude Cookbook converts text values to floats first and counts anything it cannot convert as 0, which keeps the sum running. The field that needs this care is `amount` in the results of the Cost API endpoint `cost_report`, because it can be a string. The same logic as a helper:

```python
def to_number(amount):
    if isinstance(amount, str):
        try:
            return float(amount)
        except (ValueError, TypeError):
            return 0
    return amount
```